Port 443 has to be open from Office on each device to the agency's Claude for Government host, so that Office can reach it over HTTPS. The installed Office must be a build that appears among the supported versions for Excel, Word, and PowerPoint. Microsoft's Centralized Deployment requirements add more: they list the Microsoft 365 Apps versions and Exchange Online mailboxes that users need. An administrator checks all of this before deploying Claude for Microsoft 365, the early access Office add-in in Claude for Government.